An engineering manager's team runs an agent connected to their issue tracker, set up from Anthropic's older sample. Before scheduling an upgrade, she asks how much will be different.

According to the README left in anthropics/claude-cookbooks, the Linear × Claude Managed Agents bridge, which links Linear to Anthropic's hosted agent runtime, works the same way after its move to anthropics/claude-quickstarts. Four things changed:

1. The agent and environment are defined in `agents/linear-assistant/*.yaml` and created with `./agents/setup.sh` and the `ant` CLI. `bun run setup` is gone.
2. The Anthropic webhook route is `/managed-agents/webhook`, not `/cma-webhook`.
3. Configuration comes from `.env`, not `.env.local`.
4. The first Linear workspace to install the agent owns the bridge, and other workspaces are refused unless listed in `LINEAR_ALLOWED_ORG_IDS`.

Her upgrade plan can use those four items as its checklist.